**Availability reference: where threshold compaction runs**

Threshold compaction is the Claude Platform feature that summarizes older context inside an ordinary request when input reaches a token threshold you set. Its status is beta, and its beta header is `compact-2026-01-12`.

**Platforms.** The feature is in beta on every platform that offers it: the Claude API, Amazon Bedrock, Amazon Bedrock (bedrock-runtime), Claude Platform on AWS, Claude Models on Google Cloud in both the Anthropic managed and Google managed forms, and Microsoft Foundry.

**Models.** Supported model IDs, grouped by family:

| Family | Model IDs |
| --- | --- |
| Fable | `claude-fable-5-2`, `claude-fable-5-1`, `claude-fable-5` |
| Mythos | `claude-mythos-5-2`, `claude-mythos-5-1`, `claude-mythos-5`, `claude-mythos-preview` |
| Opus | `claude-opus-5-6`, `claude-opus-5-5`, `claude-opus-5`, `claude-opus-4-8`, `claude-opus-4-7`, `claude-opus-4-6` |
| Sonnet | `claude-sonnet-5-6`, `claude-sonnet-5-5`, `claude-sonnet-5`, `claude-sonnet-4-6` |
| Haiku | `claude-haiku-5-5`, `claude-haiku-4-5-20251001` |

**Data retention.** Threshold compaction is eligible for zero data retention (ZDR), and restrictions apply to Covered Models. The results of server-side compaction come back in the API response and are round-tripped statelessly: the summary arrives in the response, and the client sends it back with the next request.

**Products.** The way the feature is switched on depends on the product. A Messages API caller opts in per request by listing `compact_20260112` under `context_management.edits`, after which compaction starts by default at 150,000 input tokens. Managed Agents requires no such edit, because compaction there is always active and reduces the session's conversation history so that it fits the context window.